Anthropic's HIPAA-ready configuration is offered to Enterprise and API customers, and it includes the ability to sign a Business Associate Agreement (BAA). On its page for government customers, Anthropic presents this configuration for most other government agencies, such as state and local agencies handling PHI (protected health information) or PII (personally identifiable information).